`resolved_population` is an optional number on the `claude_insights_report_triggered` activity that the Claude Compliance API returns from `GET /v1/compliance/activities`. It counts how many accounts the directory listed under the selected groups or attribute values at the moment the Smart Report, an aggregate analysis of organization usage, was triggered. There are two cases with no value: a report that covers the whole organization, and an event recorded before the field existed.